# Workshop handout: four tables, one MCP server

Today every table connects Claude to a Model Context Protocol (MCP) server. Tables with client-side MCP helpers, the Anthropic SDK functions that convert MCP types to Claude API types, manage the connection themselves. Helpers exist for Python, TypeScript, C#, Go, Java, PHP and Ruby.

## Python table

Confirm Python 3.10 or later, run `pip install "anthropic[mcp]"`, and import from `anthropic.lib.tools.mcp`. With an async Anthropic `client` and an initialized MCP session `mcp_client`, wrap each tool:

```python
from anthropic.lib.tools.mcp import async_mcp_tool

tools_result = await mcp_client.list_tools()
runner = client.beta.messages.tool_runner(
    model="claude-opus-5-6",
    max_tokens=1024,
    messages=[{"role": "user", "content": "List what you can do here."}],
    tools=[async_mcp_tool(tool, mcp_client) for tool in tools_result.tools],
)
final_message = await runner.until_done()
```

Next try `mcp_message(message)` on a prompt, then `mcp_resource_to_content(resource)` and `mcp_resource_to_file(resource)` on a resource.

## TypeScript table

Run `npm install @anthropic-ai/sdk @modelcontextprotocol/sdk`. Hand the result of `mcpTools(tools, mcpClient)` to `client.beta.messages.toolRunner()`. Prompts use `mcpMessages(messages)`. For a resource, `mcpResourceToContent(resource)` gives a content block and `mcpResourceToFile(resource)` gives a file object to upload.

## C# table

Run `dotnet add package Anthropic.Mcp` for the helpers and `dotnet add package ModelContextProtocol` for the official MCP client. The tool helper, `BetaMcp.ListToolsAsync(mcpClient)`, takes only the client and serves `client.Beta.Messages.ToolRunner()`. The rest are `BetaMcp.Messages(messages)`, `BetaMcp.ResourceToContent(resource)` and `BetaMcp.ResourceToFile(resource)`.

## Rust table

There is no helper package to add, because the Rust SDK has no client-side MCP helpers. Use a remote server's tools instead by setting `mcp_servers`, the Messages API parameter of the beta MCP connector, with a matching `mcp_toolset` in `tools`.